Non-technical employees at Ramp don't want to look at code, and technical detail won't make them faster, according to Austin Ray, a Staff Software Engineer at the company. Ramp still holds that everybody should have access to the power of a coding agent, so Ray said the company must meet these people where they are and set some things up for them in advance. The internal tool where they work with the coding agent on a daily basis is called Glass. Ray called it their "home base" in Anthropic's "Office Hours with Boris Cherny" interview "Building for the model that doesn't exist yet."